**`allowed_hosts` and `limited` networking on a self-hosted server**

`allowed_hosts` holds the hosts of an environment variable credential, a secret that the sandbox sees only as a placeholder. A self-hosted Claude Managed Agents server requires each of these hosts to appear in its `egress.allowed_hostnames` setting, and requires the credential's `networking` to have the type `limited`. A request that misses either condition gets a `400` error. After adding a host to the server's list, apply it: follow "Apply a change to the settings file" on Kubernetes, or on Docker Compose run:

```bash
docker compose up -d
```